Vylo, the meeting-recording and note-writing product in the Claude marketplace, lists eight tools on its page:

```
get_call_summaries
get_capabilities
get_transcript
list_calls
list_commitments
list_folders
list_team
list_people
```

Three of the names begin with `get_` and five begin with `list_`. The listing describes the Vylo connection to Claude as read-only.